Nadia, a DevOps engineer, is tired of keeping track of long-lived keys stored in GitHub. She wants Claude working in her team's workflows without any permanent Claude credential saved there.

The Claude Code GitHub Action, which runs Claude Code inside GitHub workflows, supports workload identity federation for this purpose. With federation, the action takes the workflow's GitHub OpenID Connect (OIDC) token and exchanges it for Claude API access through a Claude Console service account. No long-lived secret needs to be stored at all.

The exchange has one permission requirement that Nadia must not skip. The workflow has to be granted this permission:

```yaml
id-token: write
```

Her workflow already passes its own `github_token`, but that doesn't remove the requirement. The action needs `id-token: write` for the federation exchange either way. She also sets the federation inputs, including `anthropic_federation_rule_id` and `anthropic_organization_id`.